# Design note: an EFS bucket is checked at setup and again at first save

With Enterprise Frontier Safeguards (EFS, in beta), an Amazon S3 bucket in your AWS account can hold a workspace's Sealed Safety Data. The bucket passes **Test setup** in the Claude Console's **Connect storage** dialog, and Anthropic runs those checks again when you first select the bucket for a workspace and save. A rollout plan should allow for a refusal at that second point, where failed checks appear in a dialog.

**Drift since the test.** A bucket setting, the KMS key, an IAM role, or an AWS organization policy may have changed. Policies matter during **Test setup** as well. When the test says that Anthropic could not assume the verify role, and the deployment and command are correct, a single organization policy that refuses Anthropic can be behind all of the failed checks. If it is, the setup files stay as they are.

**Use by another organization.** A refusal can also mean that another Anthropic organization has used part of the setup or, where roles have fixed names such as `anthropic-efs-ingest`, the AWS account. The check beginning "Another organization's External Storage" also fails when the bucket name is in use in a different AWS account, and it can count a deleted organization's storage destinations.

**Ownership of the fix.** When that check is the sole failure under **Sealed Safety Data storage**, your team creates a bucket with a new name, key and roles through **Connect storage**. The same sole failure under **Safety Case and Transcript storage** goes to your Anthropic account team. Other failed checks under that setting, for a bucket without fixed role names, are yours to fix before saving again. Contact the account team if the message says that the bucket can't store Cases and transcripts, or that storage can't be attached for transcripts yet.